The office manager at an architecture firm, Callum, likes having Claude in the #projects channel for when someone calls on it. He doesn't like that it sometimes begins tasks nobody requested, which adds to the bill, and he has resorted to posting "Claude, please ignore this" under casual messages.

Claude Tag has a setting for this. To stop Claude from starting work on its own in a channel, turn off that channel's **Respond automatically** setting. Sessions that Claude starts unprompted bill to the organization's usage balance and appear under **Proactive** on the analytics page at `claude.ai/analytics/claude-tag`. Callum doesn't need to remove Claude to avoid paying for its presence, because reading a channel it belongs to isn't billed. Threads where someone @-mentions Claude or replies to it are billed under **Engaged**.